**I'm putting together a model allowlist for my team. Which Claude models come with their own data retention requirement?**

Seven models do, and Anthropic designates them Covered Models:

- Claude Fable 5.2, Claude Fable 5.1, and Claude Fable 5
- Claude Mythos 5.2, Claude Mythos 5.1, and Claude Mythos 5
- Claude Opus 5.6

Each Covered Model requires 30-day data retention, unless your organization qualifies to use it with zero data retention. Covered Models are the exception to Anthropic's general commitment that conversation content, meaning your prompts and Claude's outputs, is not retained by default. The requirement applies wherever these models are offered. The [Covered Models support article](https://support.claude.com/en/articles/15425695) has more on the designation.